**Same or different? A first and a later install of one Claude Enterprise MCP tunnel**

One tunnel can be served by more than one Helm install. The table sorts what the later install repeats and what it changes.

| Item | Later install |
| --- | --- |
| `tunnel.id`, `tunnel.domain` | Identical to the first |
| `gateway.config.routes` | Identical to the first |
| Working directory | New, if the existing install is kept, so that its files survive |
| `gateway.replicaCount` | Set so that all installs total three tunnel clients at most |
| Connect token | New, created by an Owner on the tunnel's page and named for this install |

The replica arithmetic depends on the chart's vocabulary. `gateway` refers to the proxy and also to the pods, and each pod runs a tunnel client together with the proxy. An install left at the default of 2 therefore leaves room for one more client:

```yaml
gateway:
  replicaCount: 1
```

Copied values still deserve a check. An Owner compares the ID and domain in `values.yaml` (or `.env` on Docker Compose) with the tunnel's page in claude.ai, since a mistaken domain gets past the setup component unnoticed.

The new token goes into a Secret in a dedicated namespace. These commands use the name `mcp-tunnel`, so substitute your install name if a stack already runs in that namespace:

```bash
kubectl create namespace mcp-tunnel
(
  printf 'Connect token: '; read -rs TOKEN; echo
  [ -n "$TOKEN" ] && printf %s "$TOKEN" |
    kubectl -n mcp-tunnel create secret generic tunnel-connect \
      --from-file=connect-token=/dev/stdin
)
```

Look for `secret/tunnel-connect created` after pasting the token.